Any edit to the `tools` array of a Claude Messages API request costs the whole conversation its prompt cache, since `tools` is the first thing in the cached prefix and everything else follows it. An application that needs a different set of available tools on a later turn can avoid that loss. The beta feature that does so is called mid-conversation tool changes, available on models such as `claude-sonnet-5-6`, and it alters tool availability between turns without disturbing the prefix.